**Is it fine to set a big `MaxTokens` and just wait?**

*I'm new to the Claude API and generating long reports from Go. A single blocking call is the simplest code. Is there any catch?*

There is one, and it's the network. Some networks drop connections that sit idle for a certain period. If that happens while you wait on a non-streaming response, the request can fail or time out without your program ever receiving Anthropic's reply.

For that reason, avoid pairing a large `MaxTokens` value with a non-streaming call in the Anthropic Go SDK. For longer-running work like your reports, consider the streaming Messages API, which you call with `client.Messages.NewStreaming()` in place of `client.Messages.New()`.